**Q: As long as I stay below my Claude fast mode rate limit, I can't get a 429, right? I want to drop my error handling for that case.**

Keep the error handling. Fast mode, the `speed: "fast"` option for higher output tokens per second, has ramp limits of its own in addition to its rate limit. Ramp limits concern sharp increases in usage: after a sudden rise in fast mode traffic, requests can return a `429` error even though your organization is still under its fast mode rate limit.

So a `429` on a fast mode request doesn't prove that the rate limit ran out. If `anthropic-fast-input-tokens-remaining` and `anthropic-fast-output-tokens-remaining` have been showing capacity, check whether your fast mode volume just jumped, for example at a product launch.